`client.setAudioParams({...})` configures audio for an `@zoom/rtms` client and is called before `client.join(payload)`. The example in the partner-built Zoom plugin's RTMS SDK Quickstart requests raw audio in the OPUS codec at 48kHz stereo, as per-participant streams in 20ms chunks with 960 samples per frame.

```javascript
import rtms from "@zoom/rtms";

const client = new rtms.Client();

// Set audio parameters before joining
client.setAudioParams({
  contentType: 2,    // RAW_AUDIO
  codec: 4,          // OPUS (default)
  sampleRate: 3,     // 48kHz
  channel: 2,        // Stereo (only with OPUS)
  dataOpt: 2,        // AUDIO_MULTI_STREAMS (per-participant)
  duration: 20,      // 20ms chunks
  frameSize: 960     // Samples per frame
});

client.join(payload);
```